**Q: Our designer wants a clean chat bubble with no links. Can we hide the sources when showing answers that Claude produced with the web search tool?**

That depends on what happens to the output before users see it. If you show the Claude API's output directly to end users, you must include citations to the original source, so the link-free bubble isn't an option in that case. The `url` and `title` fields of each `web_search_result_location` citation give you the data to render.

The rule differs when you modify the output first, for example by reprocessing it or merging it with your own material. Then you should display citations as appropriate, based on consultation with your legal team.